**Standardizing members' Claude Code cloud sessions**

Giving all members' Claude Code cloud sessions a common network access level, set of environment variables, and setup script takes an organization-shared environment, which an Owner builds on claude.ai's Cloud environments page. Disabling personal environments happens in the same place. Deciding which environment serves as the organization's default is a separate step, done at claude.ai/admin-settings/claude-code. An Owner who needs to enable or disable Projects across the organization goes to the Projects page.